**At what point in filing would a TurboTax user see the Claude-powered explanations, and what are they for?**

They appear during the federal tax review, the stage in TurboTax where customers see a summary of their return. There, the combined work of Intuit, Anthropic and Amazon Web Services (AWS) provides simple explanations of the tax calculations. Anthropic's case study on Intuit describes two purposes: helping users better understand how their tax result is calculated, and helping them feel assured that their taxes were completed correctly. The explanations are delivered through Intuit Assist for TurboTax, Intuit's AI financial assistant.